A landlord whose number is known to dozens of tenants and contractors likes the idea of new people getting a code that he can approve, instead of typing each address in himself.

The iMessage channel plugin for Claude Code offers this as the `pairing` policy, where a sender who isn't on the allowlist gets a pairing code in reply and the message is dropped. The catch is that every contact who texts the Mac will receive one. The plugin's ACCESS.md therefore says to use it only "if very few people have the number", which rules out the landlord's case.

Where `pairing` does fit, pending codes are handled with two commands:

```
/imessage:access pair a4f91c
/imessage:access deny a4f91c
```

`pair` approves the pending code and `deny` discards it. The landlord can stay on the default `allowlist` policy and use `/imessage:access allow` instead.